**Code review question: when is a hand-written tool loop justified in Go?**

*A colleague submitted a custom `for` loop around Claude API calls for a weather lookup. I'd like a rule to review against.*

Ask whether the code has one of three needs: a person must approve a tool call before it runs, the team wants custom logging, or tools execute only under certain conditions. Any of those justifies a manual loop in Anthropic's Go SDK. Without one, the recommended choice is the tool runner, `BetaToolRunner`, which is in beta and runs the tool conversation automatically.

Two side cases matter for your rule. Async tools always need a manual loop, written to their own pattern, because the runner doesn't support them. And code that already uses the runner can gate approvals inside the tool's handler.